Per-message effort is the alternative to a model switch when the turns of one Claude API conversation differ in difficulty. Effort sets how many tokens the model spends, and the per-message form changes that level between user turns. Its advantage is the prompt cache: the cached prefix is kept, whereas moving to another Claude model starts the cache over. The feature has restrictions and rules on when a change takes effect, which should be checked before adopting it.